Certificate checks in third-party Claude Desktop deployments changed in v5.11492.5 (2026-11-13). The change concerned certificates under a company certificate authority (CA) that limits DNS names. A certificate that carried IP addresses but no DNS name was refused when its common name was either an IP address or a domain the CA does not allow. Turns sent to a gateway with such a certificate fail until the certificate lists an allowed DNS name.